With no usage logs and no timestamps, a team may know just how many Claude API requests it sends over some period. Converting that volume to requests per second yields a rate, lambda. Multiplying lambda by the prompt cache's time to live (TTL) and evaluating `1 - e^(-lambda·TTL)` produces an approximate cache hit rate. This method assumes Poisson arrivals and is an approximation, not a measurement.